Suppose a pharmacy stock agent built on the Claude API spends most of each task waiting on a supplier lookup tool. Its developer has already picked a fix: cache the prompt and move to a smaller model. Neither idea touches the supplier lookup.

A latency change helps only when it reaches the part of the task where the time is spent. There are five ways to shorten a task: fewer calls, a shorter time to first token, fewer output tokens, faster output, or less time outside the model. Tool execution, the network, queues and rate-limit retries fall in the last group, so this agent needs a lever aimed there.

Given `/claude-api latency-optimize try caching and a smaller model`, the subcommand treats those two ideas as the scope and says whether each fits the code. It then mentions another lever once, because the time sits where the chosen ideas can't reach.